**What is "EFS ZDR," and can I run Claude Fable 5.1 under it?**

EFS ZDR is the zero data retention arrangement provided through Enterprise Frontier Safeguards (EFS), one of Anthropic's three data handling arrangements for the Claude API. It is in beta. Claude Fable 5.1 is a Covered Model, so it requires 30-day data retention unless your organization qualifies to use it with zero data retention. Setting up EFS is one way to use a Covered Model without that retention, provided your organization qualifies for EFS.

There is a firm restriction: don't send protected health information (PHI) to a workspace that uses EFS. EFS is not a HIPAA-eligible service, and a Business Associate Agreement (BAA) doesn't cover it.